**Hi! For a hackathon demo I want the shortest path from nothing to "the agent got my message" on Claude Managed Agents. What order do the calls go in?**

The order is agent, session, message:

```
POST /v1/agents                          CreateAgent
POST /v1/sessions                        CreateSession
POST /v1/sessions/{session_id}/events    SendEvents
```

CreateAgent saves an agent configuration, and it has to come first because sessions require a pre-created agent. CreateSession then refers to that agent; a bare ID string such as `agent="agent_abc123"` selects its latest version. SendEvents delivers your user message to the session.

In Python or TypeScript, the matching methods are `client.beta.agents.create`, `client.beta.sessions.create` and `client.beta.sessions.events.send`. They add the beta header `anthropic-beta: managed-agents-2026-04-01` automatically, whereas raw HTTP requests must include it themselves.